After Claude on iOS schedules a dentist appointment, adds milk and eggs to a grocery list or displays coffee shops on a map, the tool use behind that action remains part of the chat. Tools that work with iOS apps such as Calendar, Reminders and Maps get the same treatment as every other tool Claude uses: their use is preserved in the conversation history.